**`find_standard_statement` for ELA lessons**

`find_standard_statement` is the Learning Commons Knowledge Graph tool that the `k12-lesson-differentiation` skill (anthropics/k12-teacher-skills) uses to resolve a lesson's standard. For English Language Arts, Claude passes the subject, and adds the U.S. state as `jurisdiction` when it is known:

```
find_standard_statement(code=<code>, academicSubject="English Language Arts", jurisdiction="<state>")
```

From the result Claude extracts the verbatim standard text, its `code`, and its `caseIdentifierUUID`. When a jurisdiction was passed and the graph returns a state-specific standard, the skill requires that standard's code and text to be used verbatim.